A machine-learning engineer at a tutoring startup expected a background job to consolidate her agent's memory on the Claude API platform. The results never showed up, and she wants to know if the job was ever started or was stopped partway.

That kind of job is called a Dream: an asynchronous memory-consolidation job. The Claude Compliance API activity feed tracks it with three activity types. `platform_dream_created` means a Dream was created, `platform_dream_archived` means one was archived, and `platform_dream_cancelled` means one was cancelled before it completed.

She lists cancellations by passing the type in `activity_types[]` on `GET /v1/compliance/activities`:

```http
GET /v1/compliance/activities?activity_types[]=platform_dream_cancelled
```

Swapping in `platform_dream_created` shows whether the job was created in the first place.